**Q: I'm new to MCP tasks. If several are running at once, how does anyone tell which message goes with which task?**

Each message carries a label. Under SEP-1686, the Model Context Protocol's Tasks proposal (created 2025-10-20), every request, response and notification associated with a task MUST include the `modelcontextprotocol.io/related-task` key in its `_meta` field:

```json
{
  "modelcontextprotocol.io/related-task": {
    "taskId": "786512e2-9e0d-44bd-8f29-789f320fe840"
  }
}
```

The `taskId` inside points to the originating task, so messages stay associated with it across the entire request lifecycle. The rule covers all three message kinds, not just notifications.

This describes the experimental design recorded for the `2025-11-25` specification. The draft specification moves tasks out of the core protocol and into the `io.modelcontextprotocol/tasks` extension (SEP-2663).